Seeing the settings that actually apply in each of an organization's Claude Tag Slack workspaces takes one option on the list request, and that option brings a failure case with it. A 503 is returned whenever resolving would depend on a settings level that could not be read. The option is `include_inherited=true` on List Slack Workspaces, the Claude API's beta organization endpoint `GET /v1/organizations/claude_tag/slack_workspaces`, where it makes every workspace's `settings` show what applies in it.